`stream.try_next().await?` yields `Some(event)` for each event of a streamed response in the Claude API Rust SDK. Paired with `while let`, it keeps the loop running until the stream ends, and the `?` operator propagates any error out of the function. The stream itself is bound as mutable, with `let mut stream`.

```rust
let mut stream = client.messages().create_stream(params).accumulate().await?;
while let Some(event) = stream.try_next().await? {
    // handle event
}
```